**Migration note: retiring the one-token warm-up ping (Claude Messages API, Python)**

Our backend loaded its system prompt into the prompt cache with a `max_tokens: 1` call at boot and threw away the reply. Prompt caching lets the API resume from a stored prompt prefix, and pre-warming writes that prefix before any user needs it. We now pre-warm with `max_tokens: 0`, the preferred form wherever the request allows it. Nothing is generated, so there is no stray token to discard and no output tokens are billed, and anyone reading the code can see what the call is for.

Both calls send one `SYSTEM_PROMPT` list, so the real request matches the entry that the warm-up wrote:

```python
client = anthropic.Anthropic()

SYSTEM_PROMPT = [
    {
        "type": "text",
        "text": "You are an expert software engineer with deep knowledge of distributed systems...",
        "cache_control": {"type": "ephemeral"},
    }
]

def prewarm_cache() -> None:
    client.messages.create(
        model="claude-opus-5-6",
        max_tokens=0,
        system=SYSTEM_PROMPT,
        messages=[{"role": "user", "content": "warmup"}],
    )

def respond(user_message: str) -> anthropic.types.Message:
    return client.messages.create(
        model="claude-opus-5-6",
        max_tokens=1024,
        system=SYSTEM_PROMPT,
        messages=[{"role": "user", "content": user_message}],
    )

prewarm_cache()
response = respond("How do I implement a binary search tree?")
for block in response.content:
    if block.type == "text":
        print(block.text)
```

Two points came up during the change. The warm-up call must not set `stream: true`. A stream implies output, a zero-token budget cannot produce any, and the API answers with an `invalid_request_error`.

Timing was the other point. `prewarm_cache()` runs at startup and has to finish before user traffic is sent. The entry it writes still expires under the cache's time-to-live (TTL), which is 5 minutes by default, so our scheduler repeats the call at least every 5 minutes.